A product manager must explain to a nontechnical executive why the team, having already connected Claude to its service, also wants to write instruction packages. He needs a comparison that fits in a minute.

Anthropic's "Complete Guide to Building Skills for Claude" offers a kitchen analogy. MCP, which connects Claude to a service, provides the professional kitchen: access to tools, ingredients and equipment. Skills, which are folders of instructions for Claude, provide the recipes: step-by-step instructions on how to create something valuable. The guide says that together they enable users to accomplish complex tasks without needing to figure out every step themselves. In those terms, the manager can say that the team's MCP server built the kitchen and that the proposed skills are the recipes its users would otherwise work out alone.